Wei does freelance work for two clients. His shell holds a sign-in token from one client's organization, while the login saved in Claude Code belongs to the other's. When he tries to send the current session to the background, Claude Code declines.

This is a change made in Claude Code 2.1.337. Both the ← key and the `/background` command refuse a session that uses `CLAUDE_CODE_OAUTH_TOKEN` from the shell when the saved login belongs to another organization.

Two conditions have to hold together: the session takes its token from the `CLAUDE_CODE_OAUTH_TOKEN` variable in the shell, and the saved login is for a different organization. Wei's setup meets both, so pressing ← in place of typing `/background` brings the same refusal.